**When could the CLI first put a budget on a session?**

*I'm fairly new to this and want a spending budget on my agent sessions. Does the `ant` tool support that, and since when?*

It does. Version 1.22.0 of the Anthropic CLI (`ant`), released 2026-08-06, added support for session budgets. Watch the unit: a Managed Agents budget's amount is in cents, so "500" means $5 and not $500.

Three other features came in the same release: the advisor tool, pinned inference location, and skills auto-loading from GitHub. All four need version 1.22.0 or later, so upgrade if your installed CLI predates August 6, 2026.